**Q: We reorganized last week and deleted a few groups. Now one of them is missing from a team lead's row in the smart reports access screen. Did something break?**

Nothing broke. In Claude Enterprise smart reports, a deleted group disappears from the delegate's row in **Manage access** and from that person's selections. The same happens when a department or cost center value no longer exists. To give the team lead a replacement, go to **Analytics > Smart reports**, click **Manage access**, open their row, and choose new values. You need to be an Owner, a Primary Owner, or in a custom role with both the **Analytics** and **Identity & Access** permissions to do this.